Houseboats are rented by date range and sunset cruises are sold by the seat at one lakeside marina. A generic product-and-cart sample fits neither, so the developer needs patterns for stock tied to time.

Claude for commerce, an open-source blueprint for commerce agents on Claude, has two runnable examples of this, each with a storefront and a merchant portal over fictional data.

The travel example suits the houseboats. Customers get date-bound inventory and an itinerary component; merchants get an occupancy calendar and date-window rate moves.

The entertainment example suits the cruises. Its storefront offers timed holds, waitlists, transfers, and a venue map. Its merchant portal covers event pacing and hold releases that add real capacity.

The developer can run both, then fork the blueprint and adapt the relevant parts, as it is a reference implementation.